A law school clinic that wants student output held for supervisor sign-off before any client receives it can switch its supervision style setting from informal to a formal review queue. In Anthropic's legal-clinic plugin, from the anthropics/claude-for-legal repository, that switch is made through `/legal-clinic:customize`. The skill states that the change activates the place where student work lands for that sign-off, the `/supervisor-review-queue` command.